A restart dialog can show up immediately in Claude Desktop when the app is running on a configuration that the user saved and a device-management profile first takes effect. This happens in third-party (3P) deployments when the profile sets more than the app-behavior keys. Before v3.1623.0, released on 2026-10-20, the dialog in this situation waited for the period set by `relaunchEnforcementHours`.